**I'm new to this. Can I just pick any name I like and submit my server to the MCP Registry?**

Not any name. Before publishing to the MCP Registry (in preview), you must verify that you own your namespace through a GitHub, DNS or HTTP challenge. The namespace is the first part of a Model Context Protocol (MCP) server's name, written in reverse DNS format. A name like `io.github.username/server` is tied to a verified GitHub account, and one like `com.example/server` is tied to a verified domain. Only the legitimate owner of that account or domain can publish under it. This requirement is one of the registry's spam defenses, since it prevents arbitrary spam submissions.